**Q: Does `allowManagedPermissionRulesOnly` hit every plugin's `allowed-tools`, or are some left alone?**

Some are left alone. `allowed-tools` is the frontmatter field where a plugin's skills and commands pre-approve tools. In Claude Code v2.1.284 or later, the setting applies to that field in plugins from every source except four kinds:

- Marketplaces in your managed settings, declared in `extraKnownMarketplaces` or matched by a `strictKnownMarketplaces` entry other than `hostPattern` or `pathPattern`. Entries from an embedding host's parent settings don't count.
- Your organization's claude.ai marketplaces, when the developer is signed in to that organization, excluding a member's own uploads.
- Anthropic sources, such as built-in plugins.
- Session-only plugins, such as one loaded with `--plugin-dir`, apart from the Claude Desktop and `anthropic-skills` cases.

For plugins from any other source, developers can get permission prompts for the pre-approved tools.